A dream's output memory store is managed separately from the dream that produced it. In Claude Managed Agents, a dream (research preview) reads an existing memory store and past sessions and writes this new store. Archiving the dream does not touch the store. When the dream ends as `failed` or `canceled`, the store persists with partial contents so that what was produced before stopping can be inspected. An output store that is not needed is cleaned up through the Memory Stores API.